One engineer works on a laptop and another on a remote virtual machine with no browser, and both need to sign in to the same test health record server. mcp-server-fhir, the experimental FHIR connector in the anthropics/healthcare repository, handles both cases. Calling `connect()` with no arguments reads `FHIR_BASE_URL` and `FHIR_CLIENT_ID` from the environment and runs the SMART standalone PKCE login flow.

On the laptop, the server opens the browser and listens on `localhost:53682/53683`.

The virtual machine needs the headless path, selected with `FHIR_AUTH_MODE=manual`. There `connect()` returns the sign-in URL, and the engineer finishes by pasting the callback URL into a second tool:

```
connect_complete({callback_url})
```

Both `connect` and `connect_complete` are auth/session tools, so each one always prompts before it runs.